The operations director of a furniture distributor had an AI tool that sorted incoming emails and did nothing else. Before the next budget meeting she wanted to know whether other companies had stopped at that kind of one-step job or were handing software whole chains of work.

Anthropic's 2026 State of AI Agents Report has the comparison. Its chapter "The current landscape", which covers how organizations deploy AI agents, found that more than half of organizations, 57%, used agents for multi-step workflows, meaning work that runs through several stages. Only 10% used agents that perform single-step tasks. Her email sorter fell in the smaller group. The report describes organizations as deploying agents for work that goes well beyond chat interfaces and single-step automation.